**Q: I have my tech news articles loaded into MongoDB and the helper functions from the Claude Cookbook RAG notebook defined. Do I now run the vector search myself and then call Claude separately?**

No, one function call covers both. The last step of the Claude Cookbook tutorial "How to build a RAG system using Claude and MongoDB" (published March 6, 2024, written in Python) defines a query string and hands it to `handle_user_query` along with the MongoDB collection:

```python
query = "Give me the best tech stock to invest in and tell me why"
response, source_information = handle_user_query(query, collection)
```

Inside that function, retrieval comes first: `vector_search(query, collection)` finds matching articles by embedding similarity. Generation follows: `client.messages.create` sends the query and the retrieved details to `claude-opus-5-5`. RAG, or retrieval-augmented generation, is the name for that pairing of steps.